**Q: What was so bad about `tasks/result` in the old MCP tasks?**

SEP-2663 (created 2026-04-27) calls it a blocking trap. In the experimental tasks feature of the Model Context Protocol (MCP) `2025-11-25` specification, a client that observed `input_required` had to call `tasks/result` prematurely. The early call gave the server an SSE stream on which to send elicitation or sampling requests, and it then blocked until the entire operation completed. That forced long-lived persistent connections, which many clients and servers do not want to implement. It also conflicts with SEP-2260, which disallows unsolicited server-to-client requests outright, so the SSE semantics that justified the blocking no longer apply. SEP-2663 removes the method for these reasons.